**Decision guide: match a native token per chain, or aggregate?**

A native token such as ETH or BNB often appears on several chains in TRES Finance for a single wallet. The `tres-asset-balance-validation` skill, part of the TRES Finance plugin for Claude Code, has a rule for comparing such balances with DeBank: match per chain first, and aggregate only as a last resort.

**What does DeBank return?** According to the skill, the `all_token_list` endpoint gives a separate entry for each chain, labelled with a `chain` field. It does not add the entries together, so a per-chain counterpart is normally available.

**Does DeBank have as many entries as TRES for the symbol?** Then use the default. Take each TRES balance, read its platform context, and pair it with the DeBank entry of the same symbol and chain. A wallet holding ETH on Ethereum and ETH on Arbitrum produces two comparison rows, one against `chain: "eth"` and one against `chain: "arb"`.

**Does DeBank return fewer entries than TRES for the symbol?** This is the only case in which TRES balances are summed across chains, and the skill calls it rare. It can happen if DeBank merges certain bridged token balances. An aggregated row should carry a note like `"Aggregated: ETH (eth) + ETH (arb)"`.

**Why not aggregate every time?** The skill's reasoning is that summing blindly before comparing creates false discrepancies. If the Ethereum balance matches perfectly and the Arbitrum balance has a gap, a combined row hides the Ethereum match and shows a single misleading delta. Separate rows keep the detail and make it easy to identify the chain that is out of sync.